**Decision guide: which chart for which valuation point**

The Valuation section of an initiation report runs over pages 31-34 in report-template.md, the template used by the initiating-coverage skill in the equity-research plugin of Anthropic's anthropics/financial-services repository. The template pairs each valuation topic with a chart type. DCF below means discounted cash flow, and "comps" means comparable companies.

- **To show DCF sensitivity,** draw a heat map.
- **To trace the path from the present value of cash flows to equity value,** draw a DCF waterfall.
- **To relate growth to valuation multiple among trading comps,** draw a scatter plot of growth vs. multiple.
- **To set peers' valuation multiples side by side,** draw a grouped bar chart.
- **To show the range each valuation method produces,** draw a football field, a range chart that the template formats as horizontal bars, one distinct color per method, with a vertical line at the current stock price.
- **To present price target scenarios,** draw bars showing upside and downside.

Once the type is chosen, the template's style guidelines settle the appearance. Pick 3-5 brand colors and keep that scheme consistent across the report. Set the text in a professional font such as Arial or Calibri. Give every chart clear labels and a legend, and put a source citation at its bottom.

The surrounding text is held to the template's usage notes. All data points need citations and sources, and the work must be proofread for accuracy, especially the financial data and calculations. Positive and negative aspects are to be presented objectively, and specific data and examples are preferred to generic statements.